Finding a particular person registered for an event on RainFocus, the event marketing and management platform, can start from different details. A user might know a name, an email, a company, or a custom attribute. Claude can look up attendees by any of those four when it has the RainFocus connector, which is listed in the Claude marketplace on claude.com.